Four questions define a tool for the Claude API in TypeScript: what is it called, what input does it take, what is it for, and what code runs when it is used? The Anthropic TypeScript SDK collects the answers in one object, under the keys `name`, `inputSchema`, `description` and `run`, and that object is the argument of the beta helper `betaZodTool`. The input is written as a Zod schema, and its properties appear on the `input` value given to `run`.

```typescript
import { betaZodTool } from "@anthropic-ai/sdk/helpers/beta/zod";
import { z } from "zod";

const weatherTool = betaZodTool({
  name: "get_weather",
  description: "Get the current weather in a given location",
  inputSchema: z.object({ location: z.string() }),
  run: (input) => `The weather in ${input.location} is foggy and 60°F`
});
```